A value like `"end_turn"` tells a client why a Claude Messages API reply ended, and tool-use loops check for this kind of value. A script that switches to streaming has to look for it somewhere new. With streaming on, it is found at `delta.stop_reason` inside the `message_delta` event. Without streaming, the JSON body exposes it directly as the top-level `stop_reason`, which `jq` can extract from a captured response:

```bash
stop_reason=$(echo "$response" | jq -r '.stop_reason')
```